A growth engineer at a note-taking company pictures someone who finds its connector in Claude but has no account with the company yet. He would like that person to create one during the connection instead of leaving to register elsewhere and coming back.

Anthropic's directory offers sign-up from Claude for this case. The developer adds Claude as a sign-in option, and people can then sign up for the developer's product while they connect. The option is for a Verified MCP connector. A connector submission is approved as a Community connector by default, and Anthropic decides whether a listing becomes Verified, with no separate application for the label. The engineer should first confirm that his company's connector is Verified, and then add Claude as a sign-in option.